**Q: I assume I can tell `/brand-voice:discover-brand` to search only certain platforms instead of everything I've connected. Correct?**

Correct. The `/brand-voice:discover-brand` command in Tribe AI's Brand Voice plugin for Claude Cowork accepts an optional argument, and its hint reads "[company name or platforms to search]". If you name platforms in that argument, the search is limited to those platforms. A company name works differently: the command uses it for targeted searches. For example, the first line below restricts discovery to two platforms, and the second leaves the optional argument out:

```
/brand-voice:discover-brand Notion Confluence
/brand-voice:discover-brand
```